For agentic coding on Claude Sonnet 5.5, the recommended output allowance is 128,000 tokens, the most the model permits, with the response streamed. A generous allowance matters because it is shared between the reply and the model's thinking, and thinking is counted whether or not its content comes back to the caller. Other workloads also need room for both parts. The parameter that holds this value is `max_tokens`, written `MaxTokens` in C# and Go and `maxTokens` in Java and PHP.